Every Monday a ski resort's operations team wants a Word report and an Excel sheet of lift usage, written in the resort's own terminology. The developer plans to produce both from Claude Code and wonders whether ready-made help for those formats comes along.

It does not. Agent Skills come in two kinds: pre-built Skills from Anthropic for PowerPoint, Excel, Word and PDF tasks, and custom Skills that a team writes itself. The Claude API and claude.ai support both kinds. Claude Code supports custom Skills, but the four pre-built document Skills are not available there.

So the terminology can live in a custom Skill on any of the three products, while the documents belong on claude.ai or the Claude API. On the API, the developer references `docx` and `xlsx` by `skill_id` in `container.skills` and includes the code execution tool.